The `BasicConstraints` requirement for MCP tunnels in Claude Enterprise has two parts, and your own certificate authority (CA) certificate must satisfy both. The extension's value is `CA:TRUE`, and the extension is marked critical. The rule isn't tied to a certificate option, so it covers the CA under **Your own CA** and under **Your own server certificate**.